**Q: I take "programmatic access" on an MCP tunnel to mean I hand the stack a long-lived API key. Correct?**

No. For MCP tunnels on Claude Platform (research preview), programmatic access is built on Workload Identity Federation. You set it up while creating the tunnel, and your tunnel stack then mints short-lived API tokens from your identity provider to call the Tunnels API. Four things must be in place:

- Permission to manage federation rules.
- A registered OIDC issuer for the identity provider that your stack presents tokens from.
- A federation rule with the `workspace:manage_tunnels` scope.
- That rule's service account added to the tunnel's workspace.

With those set, the stack fetches the tunnel token and generates and registers the CA certificate automatically.